**SharedArrayBuffer browser support**

SharedArrayBuffer, the web API for shared memory in JavaScript that Zoom uses to power advanced Meeting SDK Web features, has full support with COOP/COEP headers (Cross-Origin-Opener-Policy and Cross-Origin-Embedder-Policy) in six browsers listed by the Zoom plugin's guide. Chrome, Edge and Android Chrome support it from version 92. Firefox supports it from version 79. Safari and iOS Safari support it from version 15.2.